Two home-made ways of shortening chats are on the table for a home-renovation estimator on Claude Fable 5.2. One summarizes old turns and keeps the last few word for word. The other builds a summary while the user keeps chatting and swaps it in later.

Both fail the preserved-thinking check, which ties each `thinking` block to the system prompt, tools and messages before it. The first, keep-tail compaction, fails on the kept turns, because their thinking was produced with the full history present. The second, background compaction, fails the same way on every turn produced above the swap point.

Neither has an append-only client-side form, one that leaves sent content unchanged, without the `compact-2026-09-04` beta. Otherwise the choices are server-side compaction or context editing, simple compaction (summary plus new turn only), or keeping the scheme while stripping thinking or sending `drop_block`.